**Question:** I've scripted plenty of deployments and like to know where the guardrails are. How strict is `build-manifest.mjs` in the claude-for-msft-365-install plugin about what I pass it?

**Answer:** The script, which builds the Claude Office add-in manifest from `key=value` arguments, treats names and values differently. Key names are validated strictly, so an unknown key fails hard. A misspelling of `gcp_region`, for example, would stop the run. Values only get shape hints: if one doesn't look as expected, the script warns you but doesn't block. The reason for the looser handling is that an organization's infrastructure may look different from what the script anticipates. A run that completes has therefore confirmed your key names, while a warning about a value is yours to judge.